**I came across something called Revax in the Claude marketplace. What is it, and who is it meant for?**

Revax is an AI tax research assistant built for accountants and professional tax advisers. The Claude marketplace lists it as an MCP for Revax's tax research platform, which is the connection that brings the platform's research tools into Claude, and the listing carries an "Add to Claude" button. Its audience is practitioners whose work involves tax research. Once it is added, Revax says, an accountant can put a tax question to it and receive a researched answer with citations.